Reviewing two pull requests to Anthropic's Python SDK, a security engineer meets the same question twice: what should the code do with a value it has never seen? The first change decides whether an action is allowed. The second folds incoming events into a running result.

The `CLAUDE.md` contributor guide in anthropics/anthropic-sdk-python gives the two cases different answers, under a mistake it calls "Failing open on unknown values." Failing open means allowing something when the check doesn't recognize its input. A permission or security decision must not do that: it treats an unrecognized value as a denial.

Data follows another rule. An accumulator, the code that builds up a result from events, matches the event types it knows and returns everything else unchanged, as `lib/sessions/_accumulate.py` does. The engineer asks the first author to deny unknown values and the second to pass unknown events through.